Section 10.5 guidance in Anthropic's clinical-trial-protocol skill (anthropics/healthcare) lists three supporting roles. The medical monitor, if applicable, handles safety oversight, review and causality of serious adverse events, dosing decisions and emergency unblinding, and evaluates stopping rules if there is no DSMB (data and safety monitoring board). The biostatistician writes the statistical analysis plan (SAP), reviews and validates sample size, generates the randomization schedule and performs analyses, including planned interim analyses. A steering committee, if applicable, made up of the PI, sponsor, key opinion leaders (KOLs) and biostatistician, covers protocol design and amendments, study oversight and publication/authorship decisions.